A cardiology fellow is choosing between two main outcomes for her first trial: the average drop in blood pressure, or the share of patients whose treatment succeeds. She wants to know whether the choice affects how the trial is sized.

It does. For sample size calculation, the clinical-trial-protocol skill in Anthropic's life-sciences repository classifies the primary endpoint into one of three types:

- Continuous covers a mean change or score change, such as "Mean change from baseline in systolic blood pressure".
- Binary covers a proportion, success rate or response rate, such as "Proportion of participants achieving treatment success".
- Time-to-event covers survival or time to progression. The skill notes this is not commonly used as a primary endpoint in Phase 2/3 but is possible.

Her first option is continuous and her second is binary, and the skill asks for different parameters for each.